Five storage products are named in the connector table of Anthropic's Legal Productivity Plugin, found in the knowledge-work-plugins repository. Dropbox, SharePoint and Google Drive are given as other options, while Box and Egnyte are the two whose MCP servers come included. All five fall under a single category, cloud storage, which the plugin's files write as `~~cloud storage`.